# How to Start a Zoom OAuth Request with PKCE

These steps follow the PKCE (Proof Key for Code Exchange) guide in the OAuth skill of the Zoom partner-built plugin, found in Anthropic's `anthropics/knowledge-work-plugins` repository. They take an app from generating its values to receiving an authorization code.

**1. Know the two values.** The `code_verifier` is a random string, 43 to 128 characters long, that the app creates and keeps secret. The `code_challenge` is the SHA256 hash of that verifier, and it is the value sent to Zoom when authorization begins.

**2. Generate them.** The guide's `generatePKCE()` function uses the JavaScript `crypto` module:

```javascript
const crypto = require('crypto');

function generatePKCE() {
  const verifier = crypto
    .randomBytes(32)
    .toString('base64url');

  const challenge = crypto
    .createHash('sha256')
    .update(verifier)
    .digest('base64url');

  return {
    code_verifier: verifier,
    code_challenge: challenge
  };
}
```

The verifier comes from 32 random bytes encoded as base64url, with no padding. Hashing that string with SHA256 and digesting to base64url gives the challenge. The guide's example output is:

```javascript
// {
//   code_verifier: "dBjftJeZ4CVP-mB92K27uhbUJU1p1r_wW1gFWFOEjXk",
//   code_challenge: "E9Melhoa2OwvFrEMTJguCHaoeK1t8URWbuGJSstw-cM"
// }
```

**3. Send the authorization request.** Direct it to `https://zoom.us/oauth/authorize` and include `code_challenge={HASH}` along with `code_challenge_method=S256`. The hash goes in the request, while the verifier stays with the app.

**4. Receive the code.** Zoom stores the challenge during authorization. Once the user authorizes the app, Zoom returns an authorization code.